**Q: I'm new to this and a bit nervous. How does the clean-data-xls skill decide which part of my spreadsheet to look at? Do I have to tell it?**

You can, but it isn't required. In its first step, called Scope, the clean-data-xls skill from Anthropic's anthropics/financial-services repository tells Claude to use the range you give, for example `A1:F200`. If you give no range, the instruction is to take the full used range of the active sheet. Within that area, Claude is told to profile each column: detect its dominant type, which is text, number or date, and identify outliers. Scoping comes before the steps that detect issues, propose fixes and apply them.